**The `write:claude_code_managed_settings` scope**

`write:claude_code_managed_settings` is the scope that an Admin API key must carry to call `POST /v1/organizations/claude_code/managed_settings/rbac_group_default`, the Claude API endpoint that sets, replaces or clears the default Claude Code managed settings. The accepted credential is an organization-level Admin API key with that scope. The endpoint belongs to the Claude Code Managed Settings API, which is in beta and limited to Claude Enterprise organizations.